Escape-room owners get puzzle storylines from a generator with a TypeScript front service and a C# back office, both on earlier Anthropic SDKs for Claude on Amazon Bedrock (`bedrock-runtime`). To credit each venue, the developer supplied an override containing just the venue's identifier, expecting it to be merged with the prompt and settings.

No merge happens in these two languages. On an earlier SDK, the user profile ID that attributes a request to an end customer is added to the body as `user_profile_id`, using `body` in TypeScript and `MessageCreateParams.FromRawUnchecked()` in C#. Either option replaces the whole request body. The override must therefore include every field of the request, such as `model`, `max_tokens` and `messages`, along with `user_profile_id`. The `model` value and, when streaming, `stream: true` stay exactly as they were, since the SDK builds the URL from them. Claude Opus 4.1 requests should leave the ID out.